**`memory_store_id` and `memory_version_id` path parameters**

`memory_store_id` and `memory_version_id` are the two path parameters of the Retrieve a Memory Version endpoint in the beta Claude API on Amazon Bedrock, and both are strings. `memory_store_id` is the ID of the memory store that holds the version, in the form `memstore_...`. `memory_version_id` is the ID of the memory version to retrieve, in the form `memver_...`. A memory version is one entry in a memory's change history. The parameters fill these positions:

```
GET /anthropic/v1/memory_stores/{memory_store_id}/memory_versions/{memory_version_id}
```